# The `client-comms/` Folder in Claude for Law School Clinics

Claude for Law School Clinics is the `legal-clinic` plugin in Anthropic's GitHub repository `anthropics/claude-for-legal`. It is built for clinics where law students, supervised by clinical professors, provide free legal services to people who cannot afford representation. One of its folders, `client-comms/`, holds the communication logs for the clinic's cases.

## Structure

Every case has its own folder inside `client-comms/`, and every folder contains a running file named `log.md`. That file tracks each client contact in both directions, incoming and outgoing, whether it took place by phone, email, text, letter or in-person meeting. The command `/legal-clinic:client-comms-log` produces the file and appends to it.

A log's path follows this pattern:

```
client-comms/[case-id]/log.md
```

The folder name, which the folder's README calls the slug, has to match the ID that the case carries elsewhere, such as in the intake record and in the `case_id` field of `deadlines.yaml`. The README states the rule as "One case = one folder."

## Purpose

The README gives four reasons for keeping the log:

1. **Malpractice defense.** A claim that "we communicated X on date Y" needs a record behind it.
2. **Continuity at handoff.** The log carries the client's story from one student to the next.
3. **Pattern visibility.** A run of entries can show something that a single contact does not.
4. **Client file retention.** Law school clinics have retention obligations, and the log forms part of the complete file.